# Code review: a sandbox pod spec for the cma-dispatcher direct path

This pod-spec excerpt comes from a SandboxTemplate proposed for `cma-dispatcher` with `-claim-mode direct`, the path where the dispatcher creates each Sandbox itself. The Secret `env-key` holds the CMA environment key.

```yaml
automountServiceAccountToken: false
containers:
  - name: fetch
    resources:
      limits: { cpu: "1", memory: 256Mi }
  - name: worker
    envFrom:
      - secretRef: { name: env-key }
    resources:
      limits: { memory: 2Gi }
volumes:
  - name: cache
    hostPath: { path: /var/cache }
  - name: workspace
    emptyDir: {}
```

**Correct.** Both `fetch` and `worker` exist, `automountServiceAccountToken` is false, and `shareProcessNamespace` is unset (false would pass too).

**Fails: `envFrom` on `worker`.** No container may carry the environment key, whether as an env of that name, a valueFrom, an envFrom, or a mounted Secret or ConfigMap. A Secret or ConfigMap that preflight cannot read counts as carrying the key.

**Fails: no cpu limit on `worker`.** Every container, init containers included, needs a cpu and a memory limit.

**Fails: `hostPath`.** Allowed volumes are emptyDir, configMap, secret, persistentVolumeClaim, or projected with a configMap or secret source. None may project a service-account token, ClusterTrustBundle or PodCertificate.

**Warns: `workspace` as emptyDir.** Only a persistentVolumeClaim source passes cleanly. Any other source warns that a suspend discards `/workspace`, even with a workspace claim size configured.

**Keep true after edits.** No container may read a `kubernetes.io/service-account-token` Secret by mount, envFrom or env valueFrom (an unreadable Secret counts as one), and only `fetch` may set `CMA_DISPATCHER_URL`, `CMA_SA_TOKEN_FILE` or `CMA_CA_FILE`. The resulting Sandbox, nonce Secret reference included, must pass a dry-run create with no field dropped by the served schema.